**`bootstrapUrl` and update checks on macOS and Windows**

`bootstrapUrl` points Claude Desktop at a bootstrap server, the endpoint that returns each user's configuration. On macOS and Windows, when machine-wide device management sets this key to a server of the organization's own, the app checks for updates only after it has applied a response from that server in that OS user account. No update arrives at the first launch in each account, or after `bootstrapUrl` is pointed at another host, until a response is applied. Where the server asks for a sign-in, that means signing in first. Signing out doesn't stop the checks.